**Q: We want to know whether people spend more in Claude Code or in chat. What product names should I expect from the Claude Enterprise per-user cost report?**

Request `group_by[]=product` on the legacy `GET /v1/organizations/analytics/user_cost_report` endpoint, since `product` is null otherwise. Values include `chat`, `claude_code`, `cowork`, `office_agent`, `claude_in_chrome`, `claude_design`, `claude-tag` (Claude Tag, the Claude product in Slack), `chat_cowork_unified`, `claude_meetings` and `science`. The value `cc_security_autopatch` is work that Claude Security runs for the organization.

Handle two leftovers: grouped rows can have a null `product` when usage can't be attributed to a known surface, and some unattributed usage is reported as "other". The endpoint needs a Claude Enterprise plan and an API key with the `read:analytics` scope.